Rui Chatterjee has two tools that look up project label categories from his organization's claude.ai setup. One uses an Anthropic SDK and works. He is rewriting the other as a plain HTTP call from a shell script and wonders what the SDK was adding behind the scenes.

One answer is the beta header. Each request to the Claude API's Get Project Tag Key endpoint, `GET /v1/organizations/apps/project_tag_keys/{project_tag_key_id}`, has to carry it:

```
anthropic-beta: ce-project-tags-2026-10-09
```

The SDKs and the `ant` CLI attach this header on their own, which is why his SDK tool never needed it. A hand-written request must set it explicitly, or the API returns `404`. The endpoint also requires an organization-level Admin API key with `read:project_tags`, and it is in beta for eligible Claude Enterprise organizations.